**Questions and answers: the numbers in a token usage response**

These answers cover `GET /v1/organizations/analytics/usage`, the Claude API's Get Token Usage By Dimension endpoint. It is in beta, requires an API key with the `read:analytics` scope or an Admin API key, and is unavailable to organizations with HIPAA readiness enabled.

**Which metrics does a row report?**
The `usage` object has `uncached_input_tokens`, `cache_creation` (input tokens for cache creation), `cache_read_input_tokens`, `output_tokens`, `total_tokens`, `requests`, and `server_tool_use.web_search_requests`, the number of web search requests made.

**Why are rows in this order?**
The default `order_by` is `total_tokens`, the count across all token types.

**Is `requests` always a count of HTTP calls?**
No. It normally counts API requests in the row's scope, and it can be null. For sandbox or code-execution events it counts execution spans, and such rows surface with `product: null`.

**How do I split tokens by service tier?**
Add `group_by[]=service_tier`. The `group.service_tier` field then reads `batch`, `flex`, `flex_discount`, `priority`, `priority_on_demand` or `standard`. Usage without a tier, such as code execution, stays null.

**Is `standard` a tier or a speed?**
Both dimensions use the word. `group.speed` is the inference speed mode, either `fast` or `standard`, and it is null unless `speed` is in `group_by[]`. `group.service_tier` is a separate field with its own `standard` value.

**Why do the latest hours look low?**
Each response is served from an export whose RFC 3339 timestamp is in `data_refreshed_at`, and data past that watermark is incomplete. Setting `ending_at` to that timestamp or earlier gives stable results.

**What if `data` is empty and `data_refreshed_at` is null?**
No export covers any part of the requested range yet.